**Using an attached service account to call Claude on Google Cloud**

The service account that GKE, Cloud Run, or Compute Engine attaches can authenticate a self-hosted Claude Managed Agents server set to `inference.provider: vertex`. A credentials file works as well, when `GOOGLE_APPLICATION_CREDENTIALS` points to it. Either identity must hold `roles/aiplatform.user` on the project, and the project needs your Claude models and the `aiplatform.googleapis.com` API turned on. Both options are forms of Google Application Default Credentials.